**Writing the refusal cases for a runbook**

Rafael administers Slack for a manufacturing company. His help desk uses a script that looks up Claude's access setup for a channel, and he wants the runbook to list each specific refusal that technicians might see.

The script calls Get Bundle (`GET /v1/organizations/claude_tag/bundles/{bundle_id}`), part of the Claude API's beta organization API. It returns one Claude Tag Bundle, a named set of access that Claude can use in a Slack channel or workspace. The endpoint has four specific error codes, and each arrives with HTTP status 403:

- `api_key_scope_missing`
- `claude_tag_writes_not_enabled`
- `compliance_configuration_restricted`
- `organization_level_scoped_api_key_required`

Each code is the value of `error.details.error_code` in the response body, so Rafael tells technicians to quote that value in their tickets. He adds a final entry for other failures, since Get Bundle can also return the Claude API's general HTTP errors.